An Agent SDK app or custom UI that drives `claude -p` as a subprocess sometimes has to halt Claude Code at a tool call, usually `AskUserQuestion`, show the question in its own interface, and continue later. A `PreToolUse` hook, which fires before the tool executes, makes that pause by returning `permissionDecision: "defer"`. The pause doesn't happen for calls in an interactive terminal session's main conversation, where the ordinary permission flow handles the call.